A developer at a bicycle retailer built a help bot that looks up product manuals before it replies. She checks its quality by typing a few questions each Friday and skimming the answers, which tells her little about whether a change helped.

The Claude Cookbook guide "Retrieval augmented generation" (published July 2, 2024) shows a measured approach for RAG, the technique of supplying Claude with retrieved documents. Its end-to-end evaluation ran over 100 questions. For each one, a judge model compared the system's Generated Answer with a reference Correct Answer. The recorded run used Claude 3 Haiku for generation and Claude 3.5 Sonnet as judge, so absolute values will differ on current models.

She can prepare questions with reference answers and let a judge compare each pair. A full run takes a while and may hit rate limits, depending on her usage tier.